Before installing anything that touches her repositories, Priya, who builds mobile games, likes to know what it reads and whether it can change her code. She is considering a tool that summarizes her AI-assisted work and wants to understand where its numbers come from.

The tool is Receipts, a Claude Code plugin, and it works from two local inputs. It reads her Claude Code session transcripts, which are stored in ~/.claude/projects. It then cross-references those transcripts against her local git history by running git commands in the projects that the transcripts mention. Those git commands are read-only, so they look at the history without modifying it. From the transcripts and the git history together, Receipts produces its report of what she shipped, which projects the work went to, and each project's share of her usage.